On her first day at a property-management software firm, a developer is asked to work on the maintenance-ticket agents. They run on the firm's self-hosted Claude Managed Agents server at `https://cma.example.com`. She has a company account and the extracted server archive, and she wants command-line access as herself.

If the administrator has set up terminal login, which signs developers in through the company's identity provider, she runs one command from the top of the extracted archive:

```bash
./cma-server-admin login https://cma.example.com
```

The command opens the identity provider's sign-in page in a browser. It then writes a profile for the `ant` CLI named `cma-server`.

One step remains before she sends requests. In a terminal kept for this server, she runs `export ANTHROPIC_BASE_URL=https://cma.example.com`, and she passes `--profile cma-server` on `ant` commands other than `ant beta:worker`.